# Worked Example: A Unity App That Cannot Join Its Zoom Session

Suppose a developer's Unity app uses the Zoom Video SDK and fails the moment it tries to join a session. Before starting deep debugging, she opens `skills/video-sdk/unity/RUNBOOK.md` in the partner-built Zoom plugin, found in Anthropic's knowledge-work-plugins GitHub repository. The file is the Video SDK Unity 5-Minute Preflight Runbook, written for use at this stage. It is a recommended operational convention rather than a required skill file, since `SKILL.md` is the skill's entrypoint.

**Is this the right surface?** The opening check asks whether the app is a Video SDK custom session flow for Unity, as opposed to Meeting SDK. She confirms that it is, and that session events drive the UI and state instead of meeting semantics. She also notes the runbook's remark that JS/native bridge synchronization checks are required on wrapper platforms.

**Is the sequence right?** She compares her code with the runbook's lifecycle. SDK client or context initialization and event listener registration come first. Generating or fetching the session token from the backend is second. Joining and establishing media streams is third, and handling participant, media and control events during the active session is fourth. Her app matches this order.

**What does the symptom suggest?** In the runbook's fast decision tree, the entry reads: "Join fails immediately -> invalid/expired token or session field mismatch." That leaves her with two things to examine: whether the token is valid and unexpired, and whether the session fields match.